**Copying a `tools` entry that already has a breakpoint**

When an existing `tools` entry is pasted into a mid-conversation `tool_definition` (Claude Messages API, `inline-tools-2026-09-15` beta), its cache breakpoint can come along as part of its usual configuration. Check three things. The surrounding `tool_addition` block must not set a second breakpoint, since only one of the two locations may. The breakpoint uses up part of the request's breakpoint limit. And the definition must not be deferred, because deferred definitions can't have one. The field in question is `cache_control`.